A school-timetabling app on Claude Fable 5.1 pings the Claude API while administrators think over proposals. The ping loop sends each request once and ignores the outcome, and the logs show that some pings were turned away.

A prompt-cache keep-alive request, meaning a `max_tokens: 0` request on the unchanged prefix every 4 minutes, can be refused by rate limits. In Anthropic's Claude Fable 5.1 tests with 45-minute pauses, three sessions that sent each keep-alive request only once lost requests to rate-limit refusals, and they were left out of the mean.

The reported keep-alive cost, $0.71 per 5-issue session, came from six further sessions that resent any refused keep-alive request within two seconds. To follow the measured setup, the app should check each ping's result and resend a refused one promptly. At that pause length, the 1-hour cache cost $0.59.